**I'm new to Claude Tag and keep seeing "skills" and "plugins". Are those the same thing?**

They're related but different. In Claude Tag, a skill is a set of instructions that teaches Claude how to use one specific tool or follow one specific process. A skill might explain which Datadog endpoints answer which questions, or it might hold your organization's incident-response runbook. A plugin is the package: it bundles one or more skills together.

If you've written skills for Claude Code, you already know how to write them here, because Claude Tag uses the same skills format as Claude Code.